Each customer of a solar-panel quoting tool gets a spending ceiling on the agent that researches their roof and local installers. When a job hits the ceiling, a sales rep should be asked whether to allow more. The developer wonders how often that prompt could appear.

In Claude Managed Agents (beta, header `managed-agents-2026-04-01`) the ceiling is the session's budget, an amount in cents, so `"500"` is $5. A session that reaches its budget pauses and fires the `session.budget_reached` webhook, which is the event to subscribe to.

The event fires at most once for each budget value you set, so a paused session does not keep producing new budget events for the same value. Changing the budget arms the event again. If the rep raises the budget from `"500"` to `"800"` and the session later reaches the new amount, `session.budget_reached` can fire once more.